New hires at a veterinary clinic chain get their company login on day one, but access to the appointment-triage agents still waits on a developer who keeps a spreadsheet of who may do what. He wants the existing staff directory to settle that.

Single sign-on, an optional feature of self-hosted Claude Managed Agents, replaces the spreadsheet. The server accepts tokens issued by your OpenID Connect identity provider and assigns roles by group, so a person's group in the directory determines the role that person has on the server.

His nightly scripts authenticate with the server API key, and they need no rewrite: the server API key keeps working alongside single sign-on. This feature is available only on a self-hosted server, so an application on the hosted Claude Managed Agents service can't use it.